An offer sent to a lapsed customer before the owner has agreed to honor it converts a problem of losing customers into a problem of refunds. To prevent that, the owner signs off on two things, the wording of the message and any offer it contains, and messages go out individually. This approval step applies to every win-back drafted under the review-reputation skill in Anthropic's Small Business plugin.